Counting warnings, the founder of a knitting-pattern app concludes that someone wrote notes on every security sign-off without telling her, and that her account somehow lacks the right to read them, even though she holds the top role.

Both conclusions go beyond what the Security posture page in claude.ai is saying. The message "This attestation may have a comment that couldn't be loaded" appears on every attestation, with or without a comment, so it reveals nothing about which ones have one. It also does not depend on role, and an Owner might get it like anyone else. She should reload the page and try again, and contact the Anthropic account team if the message stays. Clearing an attestation that she believes has no comment is unsafe, since any comment it does have would be deleted irreversibly.